**Q: I'm building a typed wrapper around the Claude API call that retrieves a project tag key. Which Anthropic headers does it take, and which can I leave off?**

Get Project Tag Key (`GET /v1/organizations/apps/project_tag_keys/{project_tag_key_id}`) lists two:

- `anthropic-version` is an optional string, for example `2026-10-21`.
- `anthropic-beta` is an array of `AnthropicBeta` values.

Only `anthropic-version` is optional. Every request must include `ce-project-tags-2026-10-09` in `anthropic-beta`, or it returns `404`; the SDKs and the `ant` CLI send that header for you. On the wire they look like this:

```bash
-H 'anthropic-version: 2026-10-21' \
-H 'anthropic-beta: ce-project-tags-2026-10-09'
```

You also authenticate with an organization-level Admin API key scoped `read:project_tags`. This Admin API is in beta for eligible Claude Enterprise organizations.